Marcus, a computer science student, keeps his coursework many folders deep on a Windows laptop. His React Native video-calling project uses the Zoom Video SDK, and its Android build is unreliable: the file `build.ninja` keeps being regenerated.

The folder location is a likely suspect. The React Native Video SDK setup guide in the Zoom plugin, a partner-built plugin in Anthropic's knowledge-work-plugins GitHub repository, says that deeply nested paths can trigger instability in the native CMake and Gradle build. It gives two examples, reanimated build trees and repeated `build.ninja` regeneration.

For Android builds on Windows, the guide recommends a short workspace path, and its example is:

```
C:\temp\rn-video-sdk-example
```

Marcus moves the project to a folder near the root of his drive and builds again. The guide says deep paths "can trigger" the instability, so a long path is a possible cause and not a certain one.